**Q: Got a Python pattern for handling a big PDF a few pages at a time?**

For memory management, the pdf skill reference in the research agent of anthropics/claude-agent-sdk-demos shows a function that works in chunks, 10 pages each by default:

```python
def process_large_pdf(pdf_path, chunk_size=10):
    reader = PdfReader(pdf_path)
    total_pages = len(reader.pages)

    for start_idx in range(0, total_pages, chunk_size):
        end_idx = min(start_idx + chunk_size, total_pages)
        writer = PdfWriter()

        for i in range(start_idx, end_idx):
            writer.add_page(reader.pages[i])

        with open(f"chunk_{start_idx//chunk_size}.pdf", "wb") as output:
            writer.write(output)
```

`PdfReader` opens the file, and `range(0, total_pages, chunk_size)` steps through the chunk starts. The `min` call keeps the last chunk from running past the final page. Every chunk gets a new `PdfWriter` and is written to its own PDF file.